Every week, Marcus's yoga studio posts new class recordings for members and pulls down old ones. His contractor is automating that against Zoom Events, where the recordings sit in a Video On-Demand (VOD) channel, and asks which permissions cover the videos themselves.

According to the granular scopes reference (`granular-scopes.md`) in the Zoom plugin for Claude, found in Anthropic's knowledge-work-plugins repository, three endpoints handle videos in a channel. Each has its own granular OAuth scope, the permission string tied to that endpoint, and each is also listed with an `:admin` variant:

- List VOD channel videos: `zoom_events:read:list_vod_channel_videos`
- Add VOD channel videos: `zoom_events:write:vod_channel_videos`
- Delete VOD channel video: `zoom_events:delete:vod_channel_videos`

These strings end in `vod_channel_videos`, which sets them apart from channel-level scopes such as `zoom_events:write:vod_channel` for creating a channel. The delete scope is plural even though its endpoint name says "video".